Ingrid leads a team that has written permission rules for its repository and keeps project instructions in `CLAUDE.md`. A colleague proposes starting Claude Code from clickable URLs in their alerts, and Ingrid asks whether sessions started that way would skip the team's setup.

They would not. The URLs in question are Claude Code deep links, which use the `claude-cli://` scheme to open a terminal session in a chosen directory. In a session launched from a deep link, the permission rules and `CLAUDE.md` for the selected directory apply the same way as in any other session. Claude Code can also ask the user to trust the directory first, so Ingrid tells her team that a trust question may appear after they click.